**To build the reply string I do `"".join(b.text for b in response.content)` in Python. Every item Claude returns has text on it, right?**

That assumption is the bug. With the Anthropic Python SDK, `client.messages.create` gives you a `response.content` list whose items can be different kinds of content block: `TextBlock`, `ThinkingBlock`, `ToolUseBlock` and others. Your one-liner reaches for `.text` without knowing which kind it is holding. Look at the `.type` attribute of each block, and read `.text` only where the type is `"text"`:

```python
for block in response.content:
    if block.type == "text":
        print(block.text)
```

The same filter repairs your join:

```python
reply = "".join(b.text for b in response.content if b.type == "text")
```